**Deterministic trigger, not always deterministic output**

Whether an automated handler in Claude Code fires predictably and whether it produces its result by fixed rules are separate questions. Firing is deterministic in every case. The result, however, comes from Claude's judgment for two types, prompt and agent, and from deterministic execution for the other three: command, HTTP and `mcp_tool`. These five are the hook types that Anthropic listed for Claude Code in "Steering Claude Code," published June 18, 2026.